**Who can switch on the browser in the Claude desktop app for the whole company, and will people get an alert once it's live?**

On Claude Team and Enterprise plans, the change is made by an Owner or Primary Owner:

1. Sign in to Claude with the Owner or Primary Owner role.
2. Open **Organization settings > Capabilities**.
3. Locate **Built-in browser** and switch it on or off.

If you're on an Enterprise plan, don't count on an alert. Claude sends users no automatic notice when the built-in browser is turned on, so announce the change yourself through your organization's internal channels.